`event_deltas[]` applies to a single stream connection in Claude Managed Agents (beta). Two connections reading the same session must each send it if both want live previews of in-progress events. The parameter is repeated once per event type, and just two types are valid:

```text
?event_deltas[]=agent.message&event_deltas[]=agent.thinking
```

A request is rejected with a 400 error when it names any other type or when it carries more than 100 values. Quote the URL in a shell, where `[]` is a glob pattern.